Kenji, an engineering manager on a payments dashboard, has dropped one chart from an upcoming release to keep it on schedule. He is unsure whether this counts as altering the company's plan or as ordinary day-to-day trimming.

The roadmap-update skill in Anthropic's product-management plugin draws the line he needs. It distinguishes a "roadmap change," which is a strategic reprioritization, from a "scope adjustment," which is normal execution refinement. The skill lists this distinction among its ways of avoiding roadmap whiplash, next to the advice to have a threshold for change and to batch updates monthly or quarterly.

By that definition, trimming a chart while the dashboard keeps its priority is a scope adjustment. Shelving the dashboard because leadership set a new strategic priority would be a roadmap change, and the skill has five steps for communicating one.